A language practice app starts a fresh agent session for each ten-minute role-play. Learners never revisit them, and the developer assumed finished conversations cleared themselves out. Thousands are still stored.

Sessions in Claude Managed Agents (beta) are stateful resources, and their transcripts persist until you delete them. The feature is not eligible for zero data retention (ZDR), except for self-hosted Managed Agents under Legacy ZDR. To tidy up, the app has to delete each session once the role-play is over.

Deletion produces `session.deleted`. That event ends any active event stream, and the session emits no further events after it. The app's stream reader should treat it as a final signal, release the connection and not attempt to reconnect. Any learner feedback worth keeping should be copied out before the delete.